# Remesh and Its Connector for Claude

Remesh is a research platform built around structured conversations with real people. A single Remesh conversation can involve hundreds of real participants at once, and it mixes question formats: participants give open-ended responses, and the platform combines those with polls, rankings, and audience segmentation, meaning the division of an audience into groups.

The Claude marketplace carries a listing for a Remesh connector, the integration that links a Remesh workspace to Claude. The listing describes that link as secure and sums up the product with the line "Research conversations with real people at scale." It names four activities that a researcher can carry out without leaving their workflow: designing studies, recruiting audiences, launching conversations, and exploring results. The listing's term for the whole span of work that the connector covers is "the full research loop."

The listing splits that loop into two parts, headed "Design and launch" and "Analyze and synthesize." The first part begins with a research objective, the thing a team wants to learn. Through the connector, a user can turn the objective into a discussion guide, then build the questions and refine them. Recruiting a targeted audience and scheduling the conversation belong to the same part.

Consider a team whose objective is to understand reactions to a new product idea. With its Remesh workspace linked to Claude, the team could move from that objective to a discussion guide, adjust the questions, recruit the audience it wants to hear from, and schedule the conversation, all through the connector.